The original-account rule affects teams that use several accounts with Claude Opus 5.6. Each conversation stays in the account where it began, or in a linked account. The rule is a Messages API migration step for code coming from Claude Opus 5.5, 5, 4.8, 4.7, 4.6, 4.5, or 4.1, and from Claude Sonnet 5. It isn't among the listed steps for Claude Sonnet 5.5 or Claude Sonnet 5.6.